Code review at a seed-catalog company turns up a puzzle. One module creates an `AnthropicBedrock` SDK client, another posts to `/anthropic/v1/messages`, and reviewer Solveig can't tell whether both follow the same setup instructions.

They belong to two different offerings on Amazon Bedrock, and the interface in the code decides which one applies:

| The code uses | Offering |
| --- | --- |
| SDK clients such as `AnthropicBedrock` | Claude on Amazon Bedrock (`bedrock-runtime`) |
| The `InvokeModel` or `Converse` API | Claude on Amazon Bedrock (`bedrock-runtime`) |
| The Messages API at `/anthropic/v1/messages` | Claude in Amazon Bedrock (`bedrock-mantle`) |

The names differ only in "on" and "in", so Solveig labels each module with the identifier in parentheses. The first gets `bedrock-runtime` and the second `bedrock-mantle`. In both cases the code authenticates with the cloud platform's credentials.